Two RBAC (role-based access control) Groups may carry the same name, since uniqueness is not enforced on group names. That condition applies to the `name` string in the Anthropic Terraform provider's `anthropic_rbac_groups` data source. Alongside it, each group in the `items` list has its ID in a separate string attribute called `id`. Neither attribute can be set through the data source, as both are read-only.